Aiko runs the Claude account for a small game studio, but a cofounder controls GitHub. She wants Claude to tidy up pull requests in their private engine repository and needs to know what to ask the cofounder for.

PR Steward, which pushes fixes to pull requests, needs three kinds of GitHub access. Aiko can hold them herself or work with someone who does:

* **Owner of the GitHub organization**, to install the Claude GitHub App and link it to the studio's Claude organization.
* **Admin of the repository**, to add branch rules. Because the engine repository is private, it also needs a paid GitHub plan.
* **Push access to each repository being added**, from the GitHub account that is connected to Claude.

The cofounder handles the app and the rules, and Aiko confirms that her connected account can push.